Daniel, a freelance web developer, has two questions after a heavy morning with Claude Code: how much has this session consumed, and how close is he to his plan's limits? He has been guessing from the length of the transcript.

Both answers are counted in tokens. A token is the unit models use to measure text, roughly ¾ of a word, and usage limits and API billing are both reckoned in them.

Claude Code answers each question with its own command. `/cost` reports token usage and spend for the current session, which covers his first question. `/usage` looks at the plan instead, showing its usage limits and his current rate-limit status. A few Claude Code commands vary by platform and plan, and typing `/` on an empty prompt shows which ones his setup offers.